**Our ops dashboard alerts on non-200 responses from the Claude API. Last night a streamed reply broke off and no alert fired. Why?**

The HTTP status of a streamed response is fixed at the start. Once the Claude API begins streaming, it has already answered with 200, and it can't replace that with an error status when something goes wrong later. It reports the failure by sending an error event inside the stream, so a monitor that watches only status codes never sees it. Alert on the exception that the SDK raises for that event instead, which in Python is `anthropic.APIStatusError`.

Also plan for what happens next. The SDK doesn't retry a request that fails through an error event, so sending it again or continuing the response is up to your code.